**Manifest changes that keep Claude Office add-in history**

Changes to the Claude Office add-in's manifest leave the user's history in place, with nothing to do. Anthropic's `claude-for-msft-365-install` plugin lists the safe cases: replacing the manifest with a new one, deleting it, uninstalling and reinstalling the add-in, moving between a sideloaded manifest and the store listing, bumping the version, and using a fresh `<Id>` to dodge the Admin Center cache. This holds as long as two things stay the same: the origin (`scheme://host:port`) the add-in is served from and the browser profile that holds the data.